**Each turn I send back just one screenshot, so image-count limits can't apply to my browser agent. Correct?**

They can, because the count covers the whole request. With the browser use tool (`browser_toolset_20260801`), screenshots and `zoom` images in earlier results are included. Once the request holds more than 20 images, a stricter per-image size limit takes effect, so an image that passed early in a session may be too large later.

The Claude API doesn't downscale toolset images. An `image` over your model's image size limits, or over the stricter limit when it applies, gets an `invalid_request_error` before Claude runs. Resize screenshots in your executor, the code that operates the browser, before you return them, and size them with the stricter limit in mind if sessions will pass 20 images.